**I'm new to Zoom Virtual Agent and want a mental picture. If I put one in my website, what sits between my page and the bot?**

The virtual-agent skill of the Zoom plugin for Claude, in the anthropics/knowledge-work-plugins repository, describes a chain of four main layers. It begins with the host app, which is your web or mobile application. The host app uses the Zoom Campaign SDK, shipped as `zcc-sdk.js`. From the SDK the path goes to campaign or entry routing, and from there to the bot conversation state. The skill draws those layers this way:

```text
Web or Mobile Host App
  -> Zoom Campaign SDK (zcc-sdk.js)
  -> Campaign or Entry routing
  -> Bot conversation state
```

So two layers stand between your page and the conversation state: the SDK and the routing.